**I'm fetching OAuth tokens with the `oauth2` crate for my Claude client in Rust. Can I use a default `reqwest` client for the token request?**

Build one with redirects switched off. In the Anthropic Rust SDK (in beta), the async function you pass to `ClientBuilder`'s `credentials()` fetches your access tokens, and a client credentials exchange involves your client secret. Refusing redirects keeps that secret from being forwarded to a different address.

```rust
use oauth2::reqwest::{self, redirect};

// Don't send the client secret on to another address
let http = reqwest::Client::builder()
    .redirect(redirect::Policy::none())
    .build()?;
```

Use this `http` client for the token request inside the credentials function, as in `request.request_async(&http).await?`, where `request` comes from `exchange_client_credentials()`.